**Apache 2.0 or MIT: which terms cover Anthropic's TypeScript client**

A license review of Anthropic's TypeScript and JavaScript client for the Claude API can turn up two licenses, because the project moved from one to the other. The MIT License still covers releases that predate the move, along with third-party contributions merged before it. The license that the project uses now is the Apache License, Version 2.0. This arrangement applies to the Anthropic SDK for TypeScript, published on npm as `@anthropic-ai/sdk`.